Code dependencies, bundled images and scripts, and any instruction or code that directs Claude to a potentially untrusted external network source are the parts of a Claude skill that deserve the closest reading. A colleague having shared the skill doesn't remove the need for this. The basic rule is that skills should come only from origins you trust; for anything less trusted, read through its bundled files first, which is the review to do before enabling the skill.